# Flashcards: MCP setup and naming on the Claude Platform

MCP is the Model Context Protocol. "Helpers" means the client-side MCP helpers, the Anthropic SDK functions that convert MCP types to Claude API types when your code manages the MCP connection.

**Which commands install the helpers for TypeScript, Go and Python?**

```bash
npm install @anthropic-ai/sdk @modelcontextprotocol/sdk
go get github.com/anthropics/anthropic-sdk-go/v2/mcp
pip install "anthropic[mcp]"
```

The Python extra requires Python 3.10 or later.

**How many commands does C# take?** Two: `dotnet add package Anthropic.Mcp`, then `dotnet add package ModelContextProtocol`.

**A project on Java 8 uses the base Anthropic SDK. Can it add the helpers?** It can't until it moves to Java 17 or later. Then it declares both:

```kotlin
implementation("com.anthropic:anthropic-java:3.27.0")
implementation("com.anthropic:anthropic-java-mcp:3.27.0")
```

**Where do converted MCP tools go?** They go to the SDK's tool runner, which handles tool execution automatically.

**Name the tool runner in each language.** Go has `client.Beta.Messages.NewToolRunner()`, C# has `client.Beta.Messages.ToolRunner()`, and PHP has `$client->beta->messages->toolRunner()`. Java uses `client.beta().messages().toolRunner()`, TypeScript uses `client.beta.messages.toolRunner()`, and Python uses `client.beta.messages.tool_runner()`.

**With the MCP connector (beta), where does an OAuth access token belong?** It is the value of `authorization_token` in the server's `mcp_servers` entry, next to `type`, `url` and `name`:

```json
{
  "type": "url",
  "url": "https://example-server.modelcontextprotocol.io/sse",
  "name": "authenticated-server",
  "authorization_token": "YOUR_ACCESS_TOKEN_HERE"
}
```

**Where is the OAuth flow explained in depth?** Read the Authorization section of the 2025-11-25 MCP specification.